Working on a small laptop, a property manager saw Claude ask for approval to search her mailbox, with the buttons partly cut off at the bottom of the side panel. She wondered whether Anthropic can tell when that happens.

Claude for M365 sends Anthropic a metric that counts permission prompts shown in the conversation. It gives the height of the add-in's pane and of the conversation inside it, each as one of a few pixel ranges, and says how much of the prompt's heading and buttons is in view. It also records how the buttons are laid out.

The metric notes whether the prompt is of a more sensitive kind: one that shows a tool's input, carries a security warning, or lists a destructive or security-flagged operation or a search of the mailbox. Her prompt qualifies. All of these are fixed values, never the prompt's text.